**`Esc` and `Ctrl+C` during a Claude Code watch**

`Esc` and `Ctrl+C` can each end a watch in a terminal session of Claude Code. A watch is Claude's ongoing work on your pull request, started by `/ship` after its review or by `/steward`. Either key can have this effect at the prompt or while Claude is working. One press can be enough, and Claude Code doesn't ask you to confirm. The Desktop app has a similar case, since stopping Claude there can end the watch too.